The memory_distill `work_request.md` prompt template, an example for Claude Managed Agents in Anthropic's claude-cookbooks repository, contains four placeholders. `{mem_dir}` stands for the memory directory. `{input_paths}` stands for the transcript files and sits inside `<inputs>` tags. `{analyzer_name}` and `{organizer_name}` stand for the names of two predefined agents. They appear in the template as follows:

```
Dream over the transcript files listed below: distill what they show into the memory directory at {mem_dir}.

<inputs>
{input_paths}
</inputs>

You have two predefined agents. "{analyzer_name}" reads one transcript and adds what it learned to memory. "{organizer_name}" tidies the whole memory once the analyzers are done.
```